The WorkOS connector for Claude authenticates with OAuth 2.0. Under this arrangement Claude acts with the user's own WorkOS identity and permissions, and it never uses a shared API key. Its activity is also confined to a single environment. The connector's Claude marketplace listing places these points under the heading "Built for enterprise trust."